A click in a browser can end with Claude Code running in a new terminal window, in a chosen directory, with an editable prompt waiting for Enter. The path between those points runs through the operating system: the browser or app forwards the URL, and the system starts Claude Code because it knows the prefix. That prefix is `claude-cli://`, the custom URL scheme behind Claude Code deep links, and it works in a way comparable to `mailto:` for email.